**Why would a connector's URL in the Claude Connectors Directory change? Should I be worried?**

*I noticed the server address for a service I connected to Claude isn't the same as it used to be. Did something go wrong?*

Most likely the provider updated its endpoint URL, the web address where its MCP (Model Context Protocol) server answers requests. Providers listed in the Claude Connectors Directory occasionally update the URL behind their listing. A typical example is moving a server from `https://mcp.example.com/sse` to `https://mcp.example.com/mcp`. This is a routine change made on the provider's side. A connector you added in Claude before the change keeps using the endpoint it was installed with, so it continues to work.